# Which SDK helper tracks what when previewing agent messages

Claude Managed Agents (beta, header `managed-agents-2026-04-01`) can stream a live preview of the agent's reply. A connection that opts in receives an `event_start` announcing an upcoming `agent.message`, followed by `event_delta` events that carry text fragments. Building the preview takes two pieces of bookkeeping: knowing which content block a fragment extends, and knowing which event it belongs to.

The accumulator helper in each SDK takes care of the first. It tracks the content-block `index` (spelled `Index` in C# and Go) for you.

The second depends on the language:

| SDK | Who keys the preview by event `id` |
| --- | --- |
| Go, Java, Ruby, C# | The helper (the field is `ID` in C# and Go) |
| Python, TypeScript, PHP | Your code, with a map that you maintain |

In Python, TypeScript and PHP, you look up the entry for a delta's event `id` and fold the delta into it. Python's helper is `accumulate_managed_agents_event`, which takes the current snapshot and an event. It folds an `event_start` or `event_delta` into an `agent.message` snapshot, and the buffered `agent.message`, which is the complete record, replaces that snapshot when it arrives. The map looks like this:

```python
previews: dict[str, BetaManagedAgentsAgentMessageEvent] = {}
```

Scope matters as well as language. Preview events have the same shape on a session thread's stream as on the session-level stream, so the same accumulation logic serves both. An application that reads several streams should run one accumulator instance for each connection.